The **Change** control in the Verification Portal sits at the end of the **Enterprise Frontier Safeguards** page. Use it to answer the PHI question for a linked organization that doesn't process protected health information (PHI) yet has no access to this Claude Platform beta. Ask your account team if **Change** or the question is missing. One warning applies to companies with a Business Associate Agreement (BAA) and Legacy Zero Data Retention (ZDR): the current organization might already hold PHI, so don't answer **No** for it, and keep the no-PHI record off it.